**We're moving from the Claude API to Amazon Bedrock and may switch models as well. Will we lose non-English capability?**

No. Multilingual support is available on every Claude model and has stable status on each of these platforms: the Claude API, Amazon Bedrock, Amazon Bedrock (bedrock-runtime), Claude Platform on AWS, Claude Models on Google Cloud (both Anthropic managed and Google managed), and Microsoft Foundry. It is always on in the Messages API, which is available on all of them. Managed Agents, where it is also always on, is listed for the Claude API, Claude Platform on AWS and Anthropic-managed Google Cloud. Claude performs particularly well on zero-shot tasks across languages, meaning tasks given without worked examples. Performance does vary by language, so test the ones you serve.